Malformed JSON is almost always what makes `render_all.sh` error while rendering a differentiated lesson, so the prescribed response is to repair the input file `differentiation.json` and run the script again. A complete failure of file generation is handled differently: Claude states the failure clearly instead of silently switching to delivering the material in chat only. These error rules are set by the Word path of the k12-lesson-differentiation skill in Anthropic's anthropics/k12-teacher-skills repository.